Subtitle editors at a localization studio can watch the coordinating agent type, but the Portuguese translator's pane shows no text forming. The developer has been filtering the session-level stream for the translator's fragments and finds none.

No filter will surface them. In Claude Managed Agents, live previews (the `event_start` and `event_delta` events carrying text during generation) are thread-scoped. A child thread's previews are delivered on that child's own stream and are never cross-posted to the session-level stream, which previews only the primary thread.

The translator pane needs its own connection to the subagent's thread, with its own opt-in:

```
GET /v1/sessions/{sid}/threads/{tid}/stream?event_deltas[]=agent.message
```

This endpoint is beta-gated, so the request must carry the managed-agents beta header. The tool also runs one accumulator, the buffer that joins deltas into running text, per open connection: one for the coordinator's stream and a separate instance for the translator's.